While reviewing a contribution to the Claude Cookbooks repository (anthropics/claude-cookbooks), a volunteer named Declan notices that a new notebook listing was placed in the middle of the catalog file rather than at the bottom, and he asks whether that is a mistake. It may be intended.

The `add-registry` command, which adds notebooks to `registry.yaml`, tells Claude to maintain alphabetical ordering by path within the file. The sort key is the `path` field, the notebook's location relative to the repository root, such as the template's value:

```yaml
  path: category/notebook_name.ipynb
```

Titles and dates do not decide the position. The command also gives a fallback: if the ordering is unclear, Claude appends the new entry to the end of the file. Declan can check the placement by comparing the new entry's `path` with the paths of the entries above and below it.